A first-party (1P) Claude API organization with zero data retention (ZDR) has two ways to access Covered Models, such as Claude Fable 5, outside Anthropic's Business Associate Agreement (BAA). It can enable standard retention in a dedicated workspace under Workspace > Manage > Privacy Controls, while its other workspaces keep ZDR. It can also contact the Anthropic account team to remove ZDR from the organization entirely. Neither configuration is covered under the BAA, so protected health information (PHI) must not be submitted through them.